`batch_days_of_cover.py` is the batch script in the StockPilot workshop's `forecasting` skill, meant for sweeps that need days-of-cover for many SKUs at once, such as the daily low-stock check. The skill tells the agent not to loop tool calls and to run this instead:

```bash
python .claude/skills/forecasting/batch_days_of_cover.py 20
```

The command returns the 20 most urgent SKUs as JSON, ranked by days-of-cover. It replaces the 100+ `get_stock_level` / `get_sales_velocity` calls that the workshop's original agent made on eval task F1.